Correct answers keep getting marked wrong in tests of a coding helper for a weather data service. The helper runs on Claude, and its developer let a model draft the scoring criteria. One line requires each answer to mention that the forecast endpoint returns a humidity field. The service's code has no such field.

Rubrics, the criteria that a judge grades outputs against, are as prone to hallucination as any other generated text. In an eval for a Claude app, a criterion that asserts a checkable fact, such as "the API returns field X," is worth verifying against docs or code before it is baked in. Left unchecked, this line rewards answers that repeat the invention.

The developer picks out every criterion that states a fact, looks each one up in the service's reference docs or response-handling code, and corrects or removes those that don't hold.